A developer at a retail chain has been asked to automate how the company handles its Claude add-ons. His first script needs a credential, and he doesn't know who issues it or where.

For the Plugins API, offered to eligible Claude Enterprise organizations, the starting step belongs to the organization's primary owner. Anthropic's instructions say to have the primary owner create an Enterprise Admin API key in Organization settings > API.

So the developer's next move is a request to that person, naming the key type and the settings location. He should also say what the key must allow: `read:plugins` to view plugins, and `write:plugins` to publish, set versions, or change access. With that key created, he can begin managing the company's plugins from his own tools.